**Q: I manage TikTok, a Facebook Page, a LinkedIn Page and Threads for a small shop. What engagement numbers could I get for those through Windsor.ai for Social Media?**

All four are covered by Windsor.ai for Social Media, the organic social connector in the Claude marketplace, with somewhat different metrics. TikTok reports include views, likes, comments, shares and follower changes. Facebook Pages and LinkedIn Pages share one set: impressions, reactions or likes, comments, shares and follower growth. Threads reports give post views, likes, replies, reposts and quotes. One difference matters if you track audience size: a follower metric is listed for TikTok, Facebook Pages and LinkedIn Pages, but the Threads list doesn't include one.